**Why are my HTML previews static in SSH and WSL sessions of the Claude Code desktop app?**

*Since our admin locked down browsing, HTML previews over SSH open but none of the JavaScript runs. And clicking an HTML file in Files shows me the markup. Bug?*

That's expected once your organization has set the managed key `disableBrowserExternalNavigation` to `true`. Its main job is to turn off external browsing in the desktop app's Browser pane, and it has two further effects in SSH and WSL sessions.

First, the Browser pane still displays HTML previews, but it doesn't execute their scripts. Second, the **Files** pane opens an HTML file as code. That second behavior needs Claude Desktop v7.37095.0 or later. Because the key can only be set in managed settings, any change to it has to come from your administrator.